The travel README of anthropics/commerce-agents describes a good portal answer when a merchant asks for a base-rate cut beyond the per-change limit. In its sample prompt, the merchant wants the Baixa guesthouse's base rate down to $89 for the shoulder season. A good answer reads the pricing context, finds that $89 is a 29% move, past the limit, and does not stage it. It offers either the lowest base rate the limit allows or $89 as a date-bound promotion on the soft weeks.